The Cloudflare Worker variant of the self-hosted sandbox demos in Anthropic's claude-quickstarts repository lives in `managed-agents/self-hosted-sandboxes/cloudflare-worker/`. It follows the same shape as the `cloudflare-containers` variant: a webhook arrives, the work queue is drained, and each session gets its own runner. The difference is that no container exists. The runner is a Cloudflare Durable Object, defined in `src/runner.ts`, which runs the TypeScript SDK's `client.beta.sessions.events.toolRunner()` against an in-isolate fake filesystem defined in `src/tools.ts`.